**Verifier agents inside `run_workflow` (Claude API orchestration mode example)**

Verifier agents make up the second wave launched by `run_workflow`, the Python function that fans subtasks out to parallel subagents in Anthropic's orchestration mode example for the Claude API. They start once the first wave has completed. No separate agent implementation exists for them: they travel the same subagent path as the first-wave workers, with a prompt asking them to refute a result. `run_workflow` then returns both items for every subtask, the original result and the verifier's verdict, so that the orchestrator (the main agent loop that requested the fan-out) can weigh them together.